To catch accidental history edits, the developer of a meeting notes assistant wraps each Claude Haiku 5.5 call in a handler that alerts on a 400 error. A teammate's code adds a calendar tool midway through some chats. The alert stays quiet in testing, so the developer concludes nothing is wrong.

Silence isn't proof. Thinking blocks, which carry the model's reasoning, go through a prefix check when they are sent back: on Claude Haiku 5.5 a block is valid only while the `system` prompt, the `tools`, and every earlier message are unchanged. Adding a tool mid-conversation changes `tools`. Failing the prefix check might or might not result in a 400 error.

The code should be ready for both outcomes rather than relying on the error alone. The team also declares the calendar tool from the first request and keeps conversations append-only.